**Decision guide: which way to turn on ultracode in Claude Code**

Ultracode is a Claude Code setting, not one of a model's effort levels. While it is on, Claude orchestrates dynamic workflows for substantive tasks, using whatever effort level the session has. It can't be used if workflows are turned off or if the model lacks `xhigh` effort support.

**You are already in a session.** Run `/effort ultracode` to enable it for the current session and `/effort ultracode off` to disable it. The `/effort` slider offers the same switch: `Tab` flips the **Ultracode** toggle and `Enter` applies it. Both the `off` form and the toggle need Claude Code v2.1.284 or later.

**You want ultracode and `xhigh` from launch.** Start with:

```
claude --effort ultracode
```

This enables ultracode and also puts the session at `xhigh`. The flag accepts `ultracode` from v2.1.203. Earlier versions printed `Unknown --effort value 'ultracode'` and started at the default effort.

**You want it in configuration.** Use the dedicated key in a settings file or with `--settings`:

```json
{
  "ultracode": true
}
```

Writing `ultracode` as the value of the persisted `effortLevel` setting or of `CLAUDE_CODE_EFFORT_LEVEL` won't work, since neither accepts it.

**You are driving Claude Code from the Agent SDK.** Send `"ultracode": true` in a control request. Alternatively, pass `effortLevel: "ultracode"`, for example in an `applyFlagSettings()` request, which behaves like the launch flag: ultracode turns on and effort moves to `xhigh`. That value also requires Claude Code v2.1.203 or later.